**Chatty question, sorry. After compacting I add a little "earlier context was condensed" note before the recent turns, and I drop one pointless "ok thanks" message right at the seam. Harmless?**

Neither is harmless if you send thinking blocks back to a Claude model with preserved thinking. With compaction (beta, `compact-2026-09-04`), the kept turns must directly follow the summarized messages. Your note inserts a message between the last summarized message and the first kept one, and dropping "ok thanks" skips one. Either move breaks the conditions, and the kept thinking fails on the first later request that sends it.

Two related edits do the same damage: changing a kept message, and sending a summarized message again. Send each kept message exactly as it appears in your history.